Polling `GET /v1/compliance/review/notices` works differently from polling for Safety Cases. This endpoint of Anthropic's beta Safety Cases API (Compliance API) returns Safety Notices, which never change and have neither `updated_at` nor `order_by`. Send `created_at[gte]` with `order=asc`, and store the largest `created_at` you read for the next run. Read all pages by sending `next_page` as `page` until it comes back `null`. Results can repeat, so match notices by `id`.